**To stop a Zoom meeting that's in progress, I update its status instead of deleting it, right?**

Yes, that matches the meeting-automation guide in the partner-built Zoom plugin for Claude. A live meeting is ended with an HTTP PUT, not a DELETE, sent to `https://api.zoom.us/v2/meetings/{meetingId}/status`. The request body is `{ action: 'end' }`, and a Bearer access token goes in the `Authorization` header. The guide reserves DELETE for removing a meeting or one occurrence of a recurring meeting. Its `axios` example for ending a live meeting is:

```javascript
async function endMeeting(meetingId) {
  await axios.put(
    `https://api.zoom.us/v2/meetings/${meetingId}/status`,
    { action: 'end' },
    { headers: { 'Authorization': `Bearer ${accessToken}` }}
  );
}
```